Claude Desktop's usage request, `GET /api/oauth/usage`, asks an LLM gateway for the user's limits. It is sent when the app starts, when the user returns to the app, and after a limit resets. Opening **Settings > Usage** sends it right away, and then every five minutes while the page is open in the active window. The request also follows Claude's replies at a capped rate. With a static API key or the `x-api-key` auth scheme, Claude Desktop doesn't request the limits.